# How to Set Up the Privacy Legal Plugin and Request a Privacy Impact Assessment

These steps use three components of Privacy Legal, a plugin on the Claude marketplace, as its listing describes them.

**1. Gather three documents.** Have your policy, your Data Processing Agreement (DPA) template and a reference Privacy Impact Assessment (PIA) ready. They are the material that the setup interview draws on.

**2. Run cold-start-interview.** This component learns your privacy practice and writes CLAUDE.md from those three documents. Use it the first time you run the plugin. Use it as well if CLAUDE.md is missing or has placeholders in it.

**3. Make single changes with customize.** When only one part of your privacy practice profile needs to change, you do not have to repeat the whole cold-start interview. The customize component guides you through the adjustment. Risk posture, escalation contacts and the DPA playbook are among the items that it can change.

**4. Ask pia-generation for an assessment.** A request such as "write a PIA" calls for this component. It produces a Privacy Impact Assessment in house format, following the structure that it learned from your seed PIA. The subject of the assessment can be a new feature, a product or a processing activity.